# The SuperBooks App Compared With the SuperBooks Connector

SuperBooks appears in the Claude marketplace (claude.com/marketplace/plugins/superbooks) under the tagline "Financial OS for small businesses." Two things share the name: the bookkeeping app, built for freelancers and small teams, and the connector that lets Claude work in a user's account. Their reach differs.

**Breadth.** The product covers bank transactions with AI categorisation, invoices, customers, a receipt inbox and document vault, a time tracker, and financial reports. The connector gives Claude a set of operations on those books.

**Reporting.** Financial reports are a feature of SuperBooks that the connector opens to Claude. Through it, Claude can pull profit & loss, burn rate, runway, spending, revenue, balances, top customers and recurring expenses.

**Money.** Here the two separate. The SuperBooks listing says that bank connections, payments and billing exist only in the app and that the connector never moves money. Claude can pull a balance through the connector, while connecting a bank remains a job for the app.

**Outbound data.** The listing names one thing that goes out: sending an invoice emails it to the customer. It says that nothing else leaves the account.

**In the chat.** According to the listing, the connector makes no purchases in-chat, generates no images, video or audio, and serves no ads.

**Plans.** The listing states that the connector works on every SuperBooks plan, so access to it does not depend on which plan a user has.